Controlling what data leaves a user's Azure environment, for Claude in Microsoft Foundry hosted on Azure, is done through the scoping of the MCP connector, the integration that lets an agent call an external tool. Getting that connector, tool search, web search, web fetch and structured outputs all working correctly on the first try is the aim of a set of setup checks. Both the scoping and the checks are taught in the webinar "Claude in Microsoft Foundry: Tool Integrations in Practice."